You add a route for a new upstream server to the proxy config of a Claude Platform MCP tunnel (research preview), yet the proxy logs `no route for host`. Compare `tunnel_domain` with the domain shown on the tunnel detail page, because the two must be exactly the same. If they agree, the proxy was likely never restarted after `config.yaml` changed. Apply the edit with `helm upgrade` on Helm, or, under Docker Compose, with `docker compose restart mcp-proxy`.